`CMA_DOCKER_SOCKET` holds the path of the Docker daemon's socket for the workers in a self-hosted Claude Managed Agents Docker Compose stack. Workers run sessions in sandbox containers, and one that can't reach the socket exits with a message naming this variable. Set it in `.env` to the daemon's socket path, then run this in the terminal used for Compose:

```bash
docker compose up -d
```